`Cd` path patterns in Claude Code, used in permission rules for the `/cd` command, share the `//`, `~/`, and `/` anchors of Read and Edit rules. Their matching differs, though: it is anchored to the whole directory path rather than working gitignore-style. A `*` matches exactly one path segment, `**` matches across segments, and a trailing `/**` also matches the root it names, so `Cd(~/code/**)` includes `~/code` itself.